Embedding third-party iframes, videos or payment gateways alongside a Zoom Meeting SDK Web meeting is possible while SharedArrayBuffer (shared memory for JavaScript) stays enabled, provided users run desktop Chrome or Edge at version 137 or later. The partner-built Zoom plugin in Anthropic's knowledge-work-plugins repository documents the header for this case. Set to either `isolate-and-require-corp` or `isolate-and-credentialless`, that header is `Document-Isolation-Policy`, and its support is limited to those browsers.